Claude Security, according to the README of its plugin for Claude Code, reasons about code the way a human security researcher does. The README positions this approach as a complement to other practices: SAST (static application security testing), dependency scanning and code review. It states that Claude Security adds to those practices rather than replacing them.